**What belongs in Allowed AWS hosts?**

*Setting up an AWS role for Claude Tag. What goes in the hosts box? Am I stuck with it afterwards?*

The **Allowed AWS hosts** field in the **Connect an AWS role** dialog lists the AWS service hosts that Claude needs to call, such as `s3.us-west-2.amazonaws.com`. Each entry has to end in `.amazonaws.com`. Choose them with care, since AWS hosts serve every AWS account and not only yours. For the first connectivity check, add `sts.amazonaws.com` too, and take it out once the check passes.

The list isn't permanent. Go to the **Claude's connectors** tab, find the connection's row, and open its **Edit connection** dialog to change the hosts.